**Three to four sentences as a minimum**

How much should be written about each tool given to a model like `claude-sonnet-5-6` through the Claude API? At least 3–4 sentences, with complex tools deserving more. That room goes to the tool's function, the situations that call for it and those that don't, the meaning and effect of every parameter, and its limits, including data it leaves out when the tool's name doesn't make that clear. No other factor matters as much for tool performance. The explanation belongs in the tool's `description` field.